Lena, an active contributor to the Model Context Protocol (MCP), thinks the project's decision-making rules could be improved and starts drafting a rewrite, planning to put it forward herself and collect a simple majority of support.

SEP-2085 (created 2025-12-05, Final) rules out that plan in two ways. First, amendments to the MCP governance structure may be proposed only by Lead Maintainers. Second, a proposed amendment takes effect only when approved by a two-thirds (2/3) majority of all Core Maintainers, so a simple majority is not enough.

Since Lena is not a Lead Maintainer, she cannot be the one to propose the amendment. Her idea can become a governance change only if a Lead Maintainer proposes it and two-thirds of all Core Maintainers approve. SEP-2085 records the design as accepted, and later changes are not reflected in it.